Targeting a specific workspace during an OIDC federation token exchange became possible in Go on 2026-05-05, with `anthropic-sdk-go` 1.40.0. The release before it, 1.39.0 from 2026-05-04, was where Workload Identity Federation entered the Anthropic Go SDK, along with auth profiles and interactive OAuth. That earlier version also let developers set headers through the environment and supplied a default HTTP client that has a timeout.